A beekeeper opens her hive-inspection assistant every second weekend, and it has forgotten which colony was given a new queen. The developer, who built it on the Claude API, is puzzled, because he already uses context editing and compaction to keep conversations manageable.

Neither of those reaches past the end of a session. Context editing prunes stale turns and compaction summarizes near the context window limit, both inside one conversation. Of the three context-management patterns for long-running agents, memory is the one for state that must persist across sessions. Claude reads and writes files in a memory directory, `/memories`, and that state survives process restarts. Memory is a client-side tool, so the developer implements the storage backend. A note about the new queen saved in June is then available to read in July.